Before moving a parcel-locker company's coding agent from Claude Opus 5.5 to Claude Fable 5.2, a developer wants to know how even Anthropic's SWE-bench Pro comparison between them was.

Two caveats apply. First, the Claude Fable 5.2 runs used grading containers with no network access. The reference solution fails under that condition on 15 of the 478 problems used for Claude Opus 5.5 comparisons, leaving 463. The Claude Fable 5.1 and Claude Opus 5.5 figures shown alongside were graded with network access, so the problem set is matched but the grading setup is not.

Second, Claude Fable 5.2's costs are estimates. The metering (prior prompt as a cache read, new tokens as a 5-minute cache write) was applied to each attempt's token totals, not to each request. The developer should run both models on the locker codebase under identical grading.